**The skill update arrived, but the agent update didn't**

You publish a new skill version and the agent uses it. You then publish a new agent version and the deployment carries on with the old one. Both outcomes are expected in the Anthropic Terraform provider when no `version` is given. An unversioned skill in the agent's `skills` argument means the latest version, whereas an unversioned `agent` on `anthropic_beta_deployment` holds its current one. To make the deployment advance, reference the agent's version:

```hcl
agent = { agent = { id = anthropic_beta_agent.reporter.id, version = anthropic_beta_agent.reporter.version } }
```